Suppose a link always serves the latest version of a report, and you want to share that report in a Claude API conversation on a model with preserved thinking. The address stays constant, but the prefix check (the API's test that content before a thinking block is unchanged) is based on the fetched bytes, which can differ later. Skip the URL for such a file and, starting from the first request, send it as base64 or as a `file_id`.